**The `model` field when counting tokens on Google Cloud (Google managed)**

The `model` field in the request body names the Claude model to count tokens for on Google Cloud (Google managed). The URL does contain a `models/` segment, but for token counting that position holds `count-tokens:rawPredict` and not a Claude model ID.

```
.../publishers/anthropic/models/count-tokens:rawPredict
```

```json
"model": "claude-opus-5-5"
```

To count for `claude-opus-5-5`, the JSON body carries that ID while the URL stays as shown.